**`#N` and `!N` labels in agent view**

A label such as `#2048` at the right edge of a row in Claude Code's agent view is a link. The `#N` form points to the background session's pull request, and the `!N` form points to a GitLab merge request. The label is separate from the state icon at the start of the row and says nothing about the session's state. Agent view opens with `claude agents` and is in research preview.